**In a code review I spotted `ANTHROPIC_AWS_WORKSPACE_ID` in our config. What does it do, and can I delete it?**

Keep it. On Claude Platform on AWS (Anthropic-operated access to Claude with AWS authentication and billing), the workspace ID is what routes each request to your Claude workspace. It is a required value with no default. The only way to drop that environment variable safely is to pass the same ID to the client constructor instead, for example in PHP:

```php
$client = new Anthropic\Aws\Client(awsRegion: '...', workspaceId: '...');
```

If the ID is absent from both places, the SDK client throws when it is constructed. If the ID is present but wrong, the symptom is different: a wrong `workspace_id` is one of the things to check when the server returns a 403.